An IT administrator maintains scripts that manage her organization's tunnels by calling `/v1/organizations/tunnels`. They still work, but a colleague mentions newer paths, and she wonders which set new work should use.

Those `/v1/organizations/tunnels` endpoints belong to the Admin API, and the Claude API's Tunnels API supersedes them. The Tunnels API uses paths under `/v1/tunnels`, for example `POST /v1/tunnels/{tunnel_id}/reveal_token` to reveal a tunnel's connector token. The older Admin API endpoints remain available during a migration window, which explains why her scripts still run, but new work belongs on the Tunnels API.

When she moves over, she needs to add the `anthropic-beta: mcp-tunnels-2026-06-22` header. The Tunnels API is in research preview and may change without a deprecation period.